A finance lead has a dozen suggestions from colleagues for where Claude could help and has to choose a first project. Anthropic's guide "The AI investment firm" advises picking one process, and choosing one the team already measures. It names three common first choices: reconciliation, the month-end close and the earnings-night model update. Suppose he picks the month-end close. The guide's next step is to record the baseline, which means writing down two things: how long the work takes today and how often it is right. He notes both for the close as his team runs it now. Those two steps come first in the guide's sequence, ahead of building the eval (a test set from real work), writing the skill and connecting systems.